# Background commands in Claude Code

Some shell commands aren't meant to finish quickly. A dev server or a watch build runs for as long as you are working. Claude Code's Bash tool, which Claude uses to run shell commands, handles these with a parameter: when Claude sets `run_in_background: true` on the call, the command starts as a background task and Claude carries on with other work while it runs. The `/tasks` command shows you these tasks and lets you stop them.

How long a background task lives depends first on who launched it. A subagent is a helper with its own context window that Claude spawns for a task. A command launched by a foreground subagent ends with that subagent's run, and it makes no difference whether the run finished, failed, or was interrupted. A command launched by the main conversation or by a background subagent outlives the final response. It continues until it exits, until it is stopped, or until it reaches its time limit.

That time limit exists only in sessions that run unattended: a run with the `-p` flag, an Agent SDK application, a CI job, or a cloud session. There it covers both Bash and PowerShell commands. In a local session in a terminal, the desktop app, or the VS Code extension, background commands have no time limit.

A background task also can't move the session to another directory. If a command containing `cd`, `pushd`, `popd`, or `chdir` keeps running in the background, later commands use the same working directory as before, and the result says so:

```text
Session cwd remains <dir>; directory changes made by the backgrounded command do not apply to subsequent commands.
```